**Q: Eval transcripts show my Claude app never gets to guidance that's already written. Should I repeat it in more places so it can't be missed?**

Adding more of the unreached content is the move to avoid. In eval hill-climbing, where you iterate on an artifact against a fixed eval, content that exists but isn't reached is a structural failure, and the remedy is reorganizing the artifact. Three kinds of change fit: consolidate duplicated facts into one table, split a monolith file into smaller ones, or fix the routing that is supposed to lead the model to the content. Repeating the guidance would create more of the duplication that consolidation is meant to remove.